**Mixing text with delayed tool output**

When an application sends Claude both some text and the output of slow custom tools in a single `user` message, the text goes last. The `tool_result` blocks lead the message, and it makes no difference which of them comes first among themselves. On the Claude API this results-before-text ordering holds for every `user` message, and it covers async tools too, where output sent after an initial running result is known as a late result.